The privacy-legal plugin's matter-workspace skill, part of Anthropic's claude-for-legal repository, does not enforce retention. Closing a matter with `/privacy-legal:matter-workspace close <slug>` archives it by moving its folder to `matters/_archived/<slug>/`; it does not delete the matter. Closed matters remain readable, and the skill treats retention policy as out of its scope.